**Writing `amount` as a string of cents**

`amount`, inside the `max_list_cost` of a Claude Managed Agents (beta) budget, is a whole number of US cents greater than zero, sent as a string. Its companion `currency` must be `USD`. A $20 cap looks like this:

```json
{
  "budget": {
    "type": "limit",
    "max_list_cost": { "amount": "2000", "currency": "USD" }
  }
}
```

A decimal such as `"25.00"` draws a 400 error. The same status is returned for zero, for a negative amount, and for any currency other than `USD`.